"No Claude credentials left in there now, right?" asks the owner of a greenhouse-monitoring startup, after the developer reports that the irrigation agent's cleanup passed its last check.

Not necessarily. The final step of migrating a `limited` cloud sandbox in Claude Managed Agents (beta) confirms just two things: no sandbox code makes a call from the list of calls to move, and no other organization's API key remains. Keys owned by the organization that runs the session, and by its trusted organizations (those whose credentials are allowed in its sandboxes), are left in place and can still be present.

To see what's left of the API keys, search the files, repositories, agent prompts, and deployments again, and check vault credentials:

```bash
grep -rnE 'ANTHROPIC_API_KEY|sk-ant-' .
```

Those leftovers get a separate job: move their remaining calls out, then remove the keys, even from a vault.